Months of back-and-forth with a client sit in a senior partner's inbox, and she has ten minutes before he arrives. She half remembers promising him something and cannot recall whether he sounded unhappy.

In Anthropic's Claude for Financial Advisors plugin, the `/pre-meeting` skill prepares a client review document and has Claude pull four things out of the email with the household (Gmail or Outlook, for example):

- Open requests or questions the client is waiting on
- Commitments the advisor made, such as "I'll get you that Roth analysis"
- Life events mentioned, such as a job change, new grandchild, home purchase, health or inheritance
- Tone or sentiment, meaning anything that suggests concern or dissatisfaction

The second item covers her half-remembered promise and the fourth covers the client's mood. She runs the skill with the household's name or email address and the review timeframe.